Three suppliers were asked to quote a gearbox cover, two have answered, and the third has gone quiet past the due date. The purchasing agent wants to know whether to count the third as out. In the supplier-quote-request skill of the Claude for Manufacturing plugin (anthropics/claude-plugins-official), a supplier that misses the due date is recorded as `no response`, never as `declined`. Claude records the days past due, which are computed, and produces a chase draft, a follow-up email that the buyer sends. The sourcing event stays open until the buyer closes it or decides, and the bid comparison states that this supplier's bid is missing. The chase draft carries nothing about the other suppliers' bids.